Storage that stops reading a file from Claude for more than 30 seconds causes the upload to fail. The same happens if it takes over 60 seconds to respond after the final byte arrives, or if it overruns the total allowance for receiving and responding. That allowance is 80 seconds, or 30 seconds plus 1 second per 4 MiB when that is longer, and the wait after the final byte is part of it. A 400 MiB file therefore gets 130 seconds. These upload time limits govern Claude connectors using the experimental `io.modelcontextprotocol/files` MCP extension.